Hannah, a technical writer, had named one of her own Claude Code skills `anthropic-skills` because it seemed a tidy label. It worked for months, and then stopped loading after she moved to a newer version of Claude Code.

The name is the cause. Claude Code reserves `anthropic-skills`, along with any name that starts with `anthropic-skills:`, for skills synced from a claude.ai account. It doesn't load an item of your own that uses such a name, and the rule covers:

* a skill folder
* a frontmatter `name`
* a file or subfolder in `.claude/commands/`
* a saved workflow

Before v2.1.282, Claude Code loaded skills and commands with these names, which explains why Hannah's skill used to work. Moving the content to `.claude/commands/` under the same name would be refused too. She needs to choose a different name and restart the session, and a startup notice tells her which item to change.